Checking a model once is enough for three deployment targets when the goal is to summarize a conversation at a moment the application selects. If the model is listed for on-demand compaction on Microsoft Foundry (hosted on Anthropic), it is also listed on Claude Models on Google Cloud (Anthropic managed) and Claude Models on Google Cloud (Google managed), because these three share a single model set. They also match in exposing the feature through the Messages API and in giving it Beta status.